Marta wrote the script that starts new machines for her team's Claude Code self-hosted runner, and it assumes only one copy runs at a time. After an upgrade she sees copies overlapping. She also wants a way for her checkout script to end a doomed session start immediately.

Claude Code 2.1.330 changed `spawn-runner` hooks to start while earlier ones are still running, up to `--hook-concurrency` per orchestrator, which is 4 by default. A hook that can't run beside another needs the value set to 1:

```text
--hook-concurrency 1
```

The same release covers her second wish. When a checkout hook exits with status 108, self-hosted runners stop the session's start at once and don't try other runners.